A value of 5000 in a usage credit spend limit record from the Claude Compliance API feed (`GET /v1/compliance/activities`) counts minor currency units, so in cents it means $50 per month. That monthly figure is the optional `amount` field, found on `extra_usage_spend_limit_created` and on `extra_usage_spend_limit_updated`, where it reports the new limit after the change. To learn whether a newly created limit is switched on, read the optional `is_enabled` boolean on the created event; the updated event has a field of the same name.